**Now that our org has an IP allowlist, can I drop the environment's host restrictions?**

Seems redundant to maintain both for our cloud sessions on Claude Managed Agents.

**Answer:** Keep them, because the two controls cover different traffic. IP allowlisting (beta, and for Managed Agents available only on the first-party Claude API) checks where your own requests come from. It does not govern the agents. A session in a cloud environment has no address for you to list, and that stays true when a scheduled deployment starts the session.

What the agent can reach is a separate setting that you still need to limit. In Managed Agents (beta), the recommended value for the environment's `networking.type` is `limited`, with only the hosts the agent needs.